**Why one download call can't cover every project attachment**

An exporter that sends every attachment of a claude.ai project to a single content endpoint is built wrong, because the Claude Enterprise Compliance API splits attachments into two kinds. File uploads are fetched one way and plain-text documents another. The loop must inspect each entry, route uploads to Download file content, and route text documents to Get project document content. The field that drives this branch is `type`, which reads `project_file` for an upload and `project_doc` for a text document.